**My self-hosted Claude Managed Agents worker gets a `secret` on the work items it claims. What is it, and can I log it for debugging?**

Never log it. In self-hosted Claude Managed Agents (beta), a claimed work item can carry a per-session credential named `secret`, spelled `Secret` in C# and Go. The worker uses it instead of the environment service key (`ANTHROPIC_ENVIRONMENT_KEY`), the key that authorizes polling the environment's work queue.

Because it belongs to one session, hand it only to the sandbox serving that session. It should not end up in an image, on a volume shared with other sessions, or in any log output.